**Two different code execution questions in the Claude Models API**

A developer can ask two separate things about a model listed by `GET /v1/models` in the Claude API. One is whether the model supports the code execution tool at all, which `capabilities.server_tools.code_execution` answers. The other is whether code running inside that tool may call the other tools in the request, as happens in programmatic tool calling and in dynamic filtering for web search and web fetch. The answer to this second question is in `capabilities.code_execution`.